**Where does my rejection reason end up?**

*The agent wants to run a tool against the wrong directory. I'd like to refuse and say so, not just block it. What do I pick in the ant CLI, and what is sent?*

At the **Allow tool call?** prompt in `ant beta:sessions connect` (`ant` 1.32.0 or later), choose the third option, **No, and tell the agent why**, then type your explanation, for example that the directory is wrong. The other two options are **Yes** and a plain **No**.

Whichever of the three you select, the CLI sends it to the Claude Managed Agents session as a `user.tool_confirmation` event. A reason that you type travels in that event's `deny_message` field.